`completed` can be the ending of a Claude Managed Agents workflow run (beta) in which some agents failed. The run executes a workflow, a program the session's agent wrote, and that program is allowed to handle a failed agent and carry on instead of letting the failure end the run. Tell the session's agent to report what failed. Your instructions can also guide what a run does when an agent fails and how it splits up the work.